**Questions from a new Claude admin about artifact controls (Team and Enterprise plans)**

*Users say they can see who else is viewing an artifact. Did someone enable that?*
Not necessarily. The feature is Artifact presence, and it is on by default on both Team and Enterprise plans. It shows who else in the organization has an artifact open, plus live activity in it. It applies only while Artifacts is on for the organization.

*Where do I turn Artifact presence off, and how fast does that work?*
The switch is in Organization settings > Artifacts. Pages loaded after the change reflect it right away. Tabs that people already have open reflect it within an hour.

*Is the setting for connected apps on the same page?*
No. Go to Organization settings > Capabilities and look under Visuals for Enable artifact connectors. With it on, users can work with artifacts that read from and write to their connected apps.

*Can I approve some apps for artifacts and block the rest?*
You can't. Enable artifact connectors is on or off for the whole organization, and it offers no way to limit which apps artifacts reach.

*Where is installing artifacts as apps controlled?*
That beta feature has two points of control: organization settings, found in Organization settings > Artifacts, and device policy, meaning mobile device management (MDM).

*What if those two disagree?*
The stricter one applies. If organization settings allow installed apps and device policy turns them off, they are off on that computer.